`subject_prefix` and `token_lifetime_seconds` are two settings for keeping a Workload Identity Federation rule narrow for Idira Secure Workload Access (SWA). The first controls which workloads get Claude API access and should contain the full SPIFFE ID; `*` belongs there only if part of the ID changes. The second limits how long the resulting access tokens last. This rule excerpt shows both:

```json
"match": {
  "subject_prefix": "spiffe://prod.example.com/k8s-nodegroup/ns/my-namespace/sa/my-service-account",
  "audience": "https://api.anthropic.com"
},
"token_lifetime_seconds": 600
```